Aisha is implementing a Model Context Protocol (MCP) client for a note-taking app. A server asks her client to run an LLM prompt and also seems to want information from connected servers added to that prompt. She needs to know what the request means and whether she must honor it.

The field is `includeContext`, an optional parameter of `sampling/createMessage`. It asks the client to attach context from one or more MCP servers, including the calling server, to the prompt. It accepts `"none"`, `"thisServer"` or `"allServers"`, and the default is `"none"`. Her client MAY ignore the request.

Two deprecations apply. The values `"thisServer"` and `"allServers"` are deprecated as of protocol version 2025-11-25 (SEP-2596), so servers SHOULD omit the field or send `"none"`. Sampling itself is deprecated as of 2026-07-28 (SEP-2577) and remains in the specification for at least twelve months.